Before a planning meeting, a product owner has sixty unscheduled requests and needs to rank them, then decide how many fit into the next cycle. The backlog described in the Canopy build plan, kept in Anthropic's archived riv2025-long-horizon-coding-agent-demo repository as `prompts/canopy/BUILD_PLAN.md`, is designed for that job.

Dragging an issue up or down reorders it by priority, and dragging it into a sprint plans it. The list can be grouped by epic, assignee or priority, and narrowed with a quick text search or an advanced filter. Bulk selection lets the owner act on many issues together. Story point totals and sprint sections that show capacity help judge how much work a sprint is taking on. In practice, the owner would group by epic, rank the items by dragging, then pull the top ones into a sprint section while watching its points against capacity.